**Screenshots are 1920x1080. Will image number 21 cause trouble?**

Not on dimensions. Once a Claude API request carries more than 20 images, each image's width and height face a stricter limit, and computer use screenshots of 1920x1080 or smaller fit within it.

The case that needs care is a capture exceeding that stricter limit. Resize such screenshots before you send them the first time. If you keep screenshots over the limit and manage history by pruning (removing older ones), prune often enough that a request never holds more than 20 images. Even at 1920x1080, the API's overall image count and request size limits still apply to a long loop.